**Q: Am I right that in commerce-builder the UI rules and the safety rules are separate skills?**

You are. The commerce-builder plugin for Claude Code, in Anthropic's anthropics/commerce-agents repository, splits them in two. `commerce-ui-tools` holds rules for presentation tools, server-side enrichment, the event stream, and adding a component. `commerce-trust-safety` holds rules for fencing, provenance and caps, identity, gate state, memory writes, and adversarial cases. Work on a new UI component therefore falls under the first skill, while questions about identity or memory writes fall under the second.